The trust engineer at a podcast hosting company likes to file a quick preliminary verdict on incidents and correct it once all the logs are in. For a report of flagged Claude messages, she plans to upload a first answer now and overwrite it through an HTTP call on Friday.

Enterprise Frontier Safeguards (beta) doesn't allow that sequence. The report is a Safety Case, and a Safety Case Response closes it, after which the response can't be changed or added to. Two channels exist: a response file written to the bucket that holds your Safety Cases, and the Safety Cases API (beta, on select platforms). Anthropic counts the first response, so each Safety Case should be answered through one channel only.

She should finish investigating and then send a single answer, within 7 calendar days of the Safety Case's `created_at`.